A nanny, cleaner, or home care worker facing a difficult moment at work may be alone, unsure, or afraid to ask another person. Helping that worker navigate the situation and advocate for themselves is the purpose Alistair Stephenson gives for the National Domestic Workers Alliance's AI support system. Stephenson, the alliance's Chief Strategy and Impact Officer, says domestic workers are both its builders and its intended users. The system is named Ask Aya.